**Questions and answers on long-running agent harnesses**

These answers concern anthropics/cwc-long-running-agents, a demo repository of example harness pieces in which a builder agent writes code and an evaluator subagent grades it.

*Is the repository required for a completion check?*
No. Claude Code's built-in `/goal` works with or without it, for example `/goal every feature in PROGRESS.md is implemented, committed, and its tests pass`. A separate fast model tests the condition after each turn until it is met, with no contract file or hooks, in interactive Claude Code, `claude -p` or Remote Control.

*How does a custom evaluator gate the loop?*
When `test-results.json` and `verify-gate` enforce evidence and `evaluator.md` decides the verdict, the user's code runs the loop. In Claude Code, a custom Stop hook launches the evaluator as a fresh `claude` process each turn and blocks on anything but `PASS`. Headless runs use a wrapper that calls `claude --agent evaluator -p` between builds. The Agent SDK uses separate generator and evaluator `query()` calls, shown in the `evaluator_optimizer` notebook.

*Must the evaluator trust the builder's screenshots?*
No. Adding `@playwright/mcp` or Claude in Chrome to `tools:` in `agents/evaluator.md` lets it open the running app itself.

*Who defines "done" for a feature?*
Under the sprint contracts pattern, builder and evaluator agree on it per feature and record it in a file the hook enforces.

*What should change after a model release?*
The README's "Re-simplify on model upgrades" pattern is to comment out harness pieces one at a time and see what is still load-bearing. It calls the agent-maintained handoff (progress notes and commits) the most capability-sensitive layer, claiming without naming a version that newer models drift less and self-scope better. It advises rechecking how much of `CLAUDE.md` remains necessary.